A maintenance supervisor has seen too many guesses lead to the wrong part being swapped. When a conveyor drive fails, she wants to know why a suspected cause is on the list and how to rule it out cheaply.

In the Claude for Manufacturing plugin, the breakdown-diagnosis skill has Claude rank candidate causes and attach four things to each one:

- the supporting evidence for that cause
- the specific prior work orders behind it
- the expected fix
- the cheapest test that would tell the candidates apart, which the skill calls the cheapest discriminating test

Because each candidate cites particular work orders, she can look up the earlier jobs herself. The test gives her crew a low-cost way to separate one suspect from another before committing to a repair.